Claude is building a Go service for a developer in Slack. Small dependencies download, but one large module fails. Claude also reads the team's Cloud Storage buckets in this channel, so that access has to stay.

The two are linked. The channel's Google Cloud connection, part of Claude Tag's federated agent access, covers `storage.googleapis.com`. Go's default module proxy redirects to a signed URL on that host. Agent Proxy adds the connection's token to such requests, and Google checks the identity's access instead of the signature, so Go can fail to download large modules (current behavior, may change).

To fix it, set `GOPROXY` to your own module mirror in the environment variables for the channel, and allow the mirror's host. The mirror must be one that doesn't redirect to Cloud Storage.